A technology journalist is writing about AI app builders. He suspects that the underlying model only writes snippets while other software does the rest, and he wants a case that spells out the model's jobs.

Anthropic's case study on Emergent does so. It says that Claude, with no version named, powers five core functions in Emergent's platform: code generation, multi-agent orchestration, autonomous debugging, visual testing and architecture decisions. Multi-agent orchestration means that different Claude instances handle specialized tasks. On the journalist's question about snippets, the case study reports that Claude's code generation produces complete applications averaging 5,000+ lines. That code spans Python backends, JavaScript frontends and database schemas, which are the definitions of how an application's data is organized.